**Q: Does the Zoom plugin's token broker only fetch a new token near expiry? I don't think I can make it throw away a token early.**

You can. `TokenBroker`, the access token cache in the Zoom plugin's "Meeting + Webhooks + OAuth Refresh Orchestration" guide, has two methods for this:

```ts
invalidate() {
  this.state.accessToken = '';
  this.state.expiresAt = 0;
}

async forceRefresh(): Promise<string> {
  this.invalidate();
  return this.getToken();
}
```

`invalidate()` empties the cached access token and resets `expiresAt` to 0. `forceRefresh()` runs `invalidate()` first and then calls `getToken()`, which now finds no usable token and starts a refresh or joins one in flight. The guide's `createMeeting` function calls `forceRefresh()` when Zoom returns a 401.